When a tool in a C# Model Context Protocol (MCP) server takes an input such as a US state code, the method signature is where that input gets explained. The text "The US state code to get alerts for." is attached to the `state` argument of the weather quickstart's `GetAlerts` method, which returns `Task<string>`. The C# MCP SDK pattern for attaching such text is an inline `[Description]` attribute on the parameter.

```csharp
[McpServerTool, Description("Get weather alerts for a US state code.")]
public static async Task<string> GetAlerts(HttpClient client,
    [Description("The US state code to get alerts for.")] string state)
```